**We run the MCP Inspector behind a reverse proxy. How do we tell it the public addresses for MCP Apps?**

The MCP Inspector's web backend has one variable for each of its two MCP Apps listeners. Set `MCP_SANDBOX_FULL_ADDRESS` to the public URL of the MCP Apps sandbox proxy. Set `MCP_APP_ORIGIN_FULL_ADDRESS` to the public origin from which app documents are served for apps that declare `_meta.ui.domain`.

```bash
MCP_SANDBOX_FULL_ADDRESS=https://sandbox.example.com \
MCP_APP_ORIGIN_FULL_ADDRESS=https://apps.example.com \
mcp-inspector --web
```

These describe the outward-facing addresses. The local ports are configured separately: the sandbox listens on `MCP_SANDBOX_PORT` (default `6275`), and the app-origin server listens on `MCP_APP_ORIGIN_PORT` (default `6278`).